**Check the TypeScript SDK version before enabling unbuffered tool input**

How a TypeScript project asks the Claude API for unbuffered tool input in the beta tool runner depends on the installed package version. A project pinned below 0.136.0 of `@anthropic-ai/sdk` copies the tool object and attaches the flag itself, as shown here. After an upgrade to 0.136.0 or later that workaround is unnecessary, since `eager_input_streaming` can be passed directly as an option to `betaZodTool()` or `betaTool()`. Either way, the flag has an effect only when the request is streamed.

```typescript
const tool = { ...betaZodTool({...}), eager_input_streaming: true }
```